Before a weekend hackathon, a developer needs a single throwaway agent that drafts replies to tenant maintenance requests. Setting up resource files in a repository feels like too much for something she will use for two days.

Claude Managed Agents allows one-off provisioning through the `ant` CLI without `ant apply`, the command that syncs resource files to the API. She runs `ant beta:agents create <<'YAML'` and supplies the request body as YAML on stdin. Later changes go through `ant beta:agents update --agent-id ... --version N`. The `beta:` prefix sets the right `anthropic-beta` header for her.

The trade-off is bookkeeping: with this approach she keeps track of the resource IDs herself. If the project outlives the weekend, `ant apply` cannot adopt an agent created this way, and a file describing it would create a second one.